A task that used to need weeks of coordination between teams can turn into a focused working session once engineers, helped by AI that fills their knowledge gaps, can work across more of the stack themselves. Tighter feedback loops and faster learning are the other benefits attributed to this broader capability. Anthropic makes these claims in its 2026 Agentic Coding Trends Report.